Three sets of rules share control over a figure that Claude posts during an incident under the claude-tag-oncall plugin. Whether, where and how it posts is decided by the loading skill, for example by `incident-investigate`'s "Only what's important" test. Form and colour of ordinary charts come from the built-in `dataviz` skill. For the time chart, volume graph and ingress/egress graph, any disagreement with `dataviz` is settled in favour of `references/charts.md`, the file that treats incident charts as evidence and fixes those shapes so each incident gets the same readable pictures.